During testing, the developer of a photo-proofing service for wedding photographers hid the Claude sign-in button behind a cookie check so that only colleagues saw it on the login page. He is about to ask Anthropic to enable registration from the service's connector, and the check is still in place.

That check should go before he submits. With sign-up from your connector, a beta feature, people who add the connector can click **Continue with Claude** in a dialog box to sign up for the product. Those people need the Claude sign-in button to sign in again, so it has to be visible to everyone.

The order of steps in the review request is: get the live OAuth app to **Active** with **Who can link** reading **Any Claude user**, show the sign-in button to all visitors, and then start the request in the Claude Console.